Restoring a Google Cloud Storage bucket after a failure comes with a deadline in Enterprise Frontier Safeguards (EFS, in beta). Bring the bucket back within about 46 hours of the request and keep each workspace on it, or you can lose that request's Sealed Safety Data (encrypted prompts, responses, and model reasoning). Anthropic retries the failed write, stops by about 72 hours after the request, and then deletes the data. Nobody can recover it after that.